**Q: Global instructions vs. projects in Claude Cowork: what's the difference?**

Global instructions cover you, and projects cover what you're working on. The first is a standing brief written once in Settings and applied to every Cowork session, holding things like your role, your acronyms and your preferred output format. A project is a workspace tied to one specific stream of work, for example a customer, a recurring deliverable or a launch. To decide where something goes, look at its subject. "Keep my briefs concise" describes you, so it fits global instructions. The meeting notes for one customer describe a piece of work, so they fit that customer's project.